The limit on read requests in the Claude Enterprise Plugins API counts every archive download made with `GET /v1/organizations/plugins/{plugin_id}/versions/{version}/content`. A plugin version's files never change, so each version should be downloaded only once. To discover versions missing from your collection, watch two fields on the plugin: `served_version_id` and `latest_version_id`. Whenever either holds an ID that is new to you, list the plugin's versions with `GET /v1/organizations/plugins/{plugin_id}/versions` and fetch only the ones you lack.